**Q: I assumed `dashboard:master` is simply `dashboard:read:admin` applied to sub accounts, with an identical API list. True?**

Almost, but the lists are not identical. The Zoom classic OAuth scope `dashboard:master` is described as "View sub account's Dashboard data", while `dashboard:read:admin` is described as "View Dashboard data". In the classic-scopes reference of the Zoom plugin for Claude (anthropics/knowledge-work-plugins), `dashboard:master` carries the same Dashboard APIs with one exception: List meetings appears under `dashboard:read:admin` and is absent under `dashboard:master`. Other meeting APIs, such as Get meeting details and List meeting participants, are listed under both scopes, and so is List webinars.